Omar runs the network for a manufacturing company. His firewall logs show blocked connections to `api.anthropic.com` from laptops where developers use the Claude desktop app. His first thought is to add the host to the list of destinations that the agent's sandbox may reach.

That is the wrong place. In Claude Desktop on third-party (3P), Claude Code's usage telemetry goes to `api.anthropic.com`, and it belongs to the non-essential telemetry category, which `disableNonessentialTelemetry` controls. Claude Code sends this data from outside the agent's sandbox, so the host requires no entry in `allowedEgressHosts`.

While the category is on, Omar should allow `api.anthropic.com` at the network perimeter and leave `allowedEgressHosts` as it is for this purpose.